# The Built-in Tools of Claude Managed Agents

Claude Managed Agents is Anthropic's pre-built, configurable agent harness, which runs Claude as an autonomous agent in managed infrastructure. It is in beta on every model. A developer who uses it does not have to write a tool execution layer, because the service gives Claude a set of built-in tools. They fall into four categories: Bash, file operations, web search and fetch, and MCP servers.

Two of the categories act inside the sandbox, the place where a session (a running instance of an agent) does its work. Bash lets Claude run shell commands there. The file operations cover five actions on sandbox files: read, write, edit, glob and grep. An agent that fixes a failing test could grep for a function name, read the matching file, edit it, and then rerun the test suite through Bash.

The third category reaches the web. Claude can search the web and retrieve content from URLs. A developer may narrow that reach with an allowlist of domains or with a blocklist of domains. The restriction is optional.

MCP servers form the last category, and they are how Claude Managed Agents connects to external tool providers. They are part of the agent definition, alongside the model, system prompt, tools and skills.

| Category | What Claude does with it |
| --- | --- |
| Bash | Runs shell commands in the sandbox |
| File operations | Reads, writes, edits, globs and greps sandbox files |
| Web search and fetch | Searches the web and retrieves URL content |
| MCP servers | Connects to external tool providers |